Programmatic token rotation for a Claude Platform MCP tunnel (research preview) on Docker Compose starts with incrementing `--token-version` in `docker-compose.yaml`. Then run these commands in `mcp-tunnel/`, substituting your federation rule ID, your organization ID and a freshly minted OIDC JWT:

```bash
export ANTHROPIC_FEDERATION_RULE_ID=fdrl_...
export ANTHROPIC_ORGANIZATION_ID=00000000-0000-0000-0000-000000000000
export ANTHROPIC_IDENTITY_TOKEN=...
docker compose run --rm setup
export TUNNEL_TOKEN=$(sudo cat data/tunnel-token)
docker compose up -d cloudflared
```

Before the setup run, also export `TUNNEL_ID=tnl_...` only if you set it during install, and `ANTHROPIC_WORKSPACE_ID=wrkspc_...` if your federation rule is workspace-scoped.